An integration engineer named Tomasz is asked to approve a request from his team. They want to let an AI assistant reach their Elasticsearch data, and before he signs off he wants to know which component sits between the assistant and the project.

The team has in mind the Elastic Cloud Serverless plugin from the Claude marketplace. Its listing answers his question in one phrase: the things the plugin lets Claude do, from running ES|QL queries to orchestrating workflows, are "all powered by Kibana's MCP Server."

Tomasz therefore writes two points in his review. First, the plugin connects Claude to an Elastic Cloud Serverless project. Second, according to the listing, the server behind those capabilities is Kibana's MCP Server. The tools named on the listing, such as `platform_core_search` and `platform_core_list_indices`, belong to this plugin.